**The check between creating an EFS profile and creating the Bedrock project**

After a platform has created a user profile for an end customer, and before it proceeds with that customer's Enterprise Frontier Safeguards (EFS) setup on Amazon Bedrock, Anthropic must approve the profile. The way to find out is to fetch the profile again by its `uprof_` ID and look for the status `active`.

```python
import anthropic

client = anthropic.Anthropic()
profile = client.user_profiles.retrieve("uprof_011CZkZCu8hGbp5mYRQgUmz9")
print(profile.programs)
```

This Python example prints the object containing the field, which is named `programs.efs.status`, or `Programs.Efs.Status` for developers working in C# or Go.